**Q: Checking my understanding of srt on Windows: if a folder was granted whole, whatever gets installed into it later is readable immediately, no re-grant?**

Correct. In the Anthropic Sandbox Runtime's Windows alpha, the profile read grant opens listed directories of your user profile to sandboxed commands. A directory granted whole carries one inheriting entry, so items created inside it are readable at once.

Two limits apply. Directories whose children are granted one by one need the grant run again for items created or replaced directly in them. And a new directory that the list does not name is never readable through the grant; you would add it as an inclusion with `srt-win profile grant --include <path>`, or a session would name it in `filesystem.allowRead`.